**Users of my tutoring app stare at an empty box before Claude's answer begins. Is there a standard name for that wait?**

The model's side of that wait is measured by time to first token, abbreviated TTFT. It is a performance metric covering the time between a language model receiving a prompt and generating the first token, or smallest unit, of its output. TTFT is an important indicator of responsiveness, and it is particularly relevant for chatbots, interactive applications, and real-time systems in which users expect quick initial feedback. A tutoring app fits that description. The clock stops at the first token, so the metric tells you when the response starts rather than when it finishes.